**Order of the pieces in an abort message?**

*Terse one: async tools, Claude Messages API, stopping a test run early. How is the `failed` result's `content` laid out?*

There are three parts, in this order:

1. What identifies the work, such as the job ID.
2. Any output that you haven't sent yet.
3. The closing text `This tool call was stopped before it finished. Its outcome is unknown.`

For a test run that produced one more failure since your last `running` result, the block looks like this:

```json
{
  "type": "tool_result",
  "tool_use_id": "toolu_01",
  "content": "Job 12: FAILED test_checkout. This tool call was stopped before it finished. Its outcome is unknown.",
  "status": "failed"
}
```

The result tells Claude only that the call has ended, so stop the test run in your own code too.